**Setting up remote Claude Code sessions when Desktop runs on Amazon Bedrock**

Before you connect Claude Desktop to a remote machine over SSH, find out how your organization runs the app. If it uses Amazon Bedrock or another third-party provider, the standard steps for adding an SSH connection are not the ones to use. Setup for SSH sessions, where Claude Code runs on a dev box or cloud VM, is covered for that case in the third-party SSH guide.